An internal dashboard at a logistics company should show every Slack channel with a badge for whether Claude is configured there. The developer pulls channels from the Claude Tag API and sees far fewer than the workspace has, and he suspects a bug.

Nothing is broken. The Claude Tag API (beta, for Claude Enterprise organizations only) covers channels and workspaces that are "set up", meaning that Claude Tag holds a settings record for them. Until that record exists, a channel has no ID in the API and doesn't show up in its lists. The complete roster of a workspace's channels lives in Slack.

The dashboard therefore needs both systems. He reads the full channel list from Slack, reads the set-up channels from the Claude Tag API's List Slack Channels, and matches the two by Slack's channel ID.